The `$ref` keyword points to a schema defined elsewhere. Claude structured outputs support it along with `$defs` and `definitions`, where reusable schemas are kept:

```json
{
  "type": "object",
  "properties": {
    "origin": { "$ref": "#/$defs/airport" },
    "destination": { "$ref": "#/$defs/airport" }
  },
  "required": ["origin", "destination"],
  "additionalProperties": false,
  "$defs": { "airport": { "type": "string" } }
}
```

An external reference, such as `'$ref': 'http://...'`, returns a 400 error. So does a recursive schema built with `$defs` or `definitions`. Some rules differ on Claude 5.5 and earlier models.